**I closed the window before saving my API key. Where can I view it again?**

*I made an Anthropic API key yesterday and assumed I could just open the Claude Console later and reveal it. I can't find any way to do that.*

You can't get it displayed again. The Claude Console shows the full key only once, when you create it, so that is the moment to copy it. A lost key is replaced by making a new one: open the API keys page, click Create key, and fill in the dialog.

This time, copy the key before you leave the screen, and give it a name that lets you identify it later.